**Restore code** and **Restore code and conversation**, two actions in the Claude Code rewind menu opened with `/rewind`, can discard work that Claude didn't do. If Claude used its file editing tools on a file in your conversation, restoring can wipe out changes that you or another session made to that file after the selected checkpoint (restore point). Commit the file or make a copy before you restore. Files untouched by Claude's file editing tools stay as they are.